**A blocked request can still leave traces with Anthropic**

The command Claude wrote to make a request in a Claude Tag session reaches Anthropic even when the request itself never does. A request is kept from Anthropic when it is blocked or answered locally by a request hook, which you install on the machine of a self-hosted Agent Proxy, the public beta proxy for self-hosted environments. The hook's reply is handed to the session, so it can show up in the transcript. Blocking withholds the request, not what Claude writes in the session.